# Runbook: a Claude stream fails after five quiet minutes

**Scope:** `client.messages.stream()` in the Anthropic TypeScript SDK.

**1. Rule out `timeout`.** On a streaming request, as on a file download, that option limits only the wait for response headers. It never ends a stream that has begun, so changing it has no effect on this failure.

**2. Check `streamIdleTimeout`.** A started stream fails by default once 5 minutes pass with no data. Set the option in milliseconds, or to `null` to remove the limit, on the client or on an individual request.

**3. On Node.js, raise the second limit.** Node's `fetch` has a separate 5-minute limit that `streamIdleTimeout` does not change. Supply an `Agent` from version 7 of `undici` through `fetchOptions`, with a matching `bodyTimeout`.

**4. Capture the request ID.** Anthropic asks for this identifier when you report a request. Most methods, such as `client.messages.create()`, return it as `_request_id` on the top-level object, copied from the `request-id` response header. A message built from a stream has no `_request_id`, so read `stream.request_id`, either inside a `text` event handler or after `finalMessage()` resolves.

```typescript
import Anthropic from "@anthropic-ai/sdk";
import { Agent } from "undici"; // version 7

const client = new Anthropic({
  streamIdleTimeout: 15 * 60 * 1000,
  fetchOptions: { dispatcher: new Agent({ bodyTimeout: 15 * 60 * 1000 }) }
});

const stream = client.messages.stream({
  max_tokens: 1024,
  messages: [{ role: "user", content: "Hello, Claude" }],
  model: "claude-opus-5-6"
});
await stream.finalMessage();
console.log(stream.request_id);
```

The last line runs only if the stream completes. For a stream that may fail partway, log `stream.request_id` from a `text` handler instead.